A ski resort's snow-report writer calls Claude on the resort's own account through Linked billing, part of the Claude Platform OAuth beta. Its Python back end must renew the resort's tokens. No Anthropic SDK covers `auth.claude.com`, so the renewal is written as an ordinary HTTP POST. The `httpx2` package comes with the Anthropic SDK:

```python
import httpx2

response = httpx2.post(
    "https://auth.claude.com/v1/oauth/token",
    json={
        "grant_type": "refresh_token",
        "refresh_token": refresh_token,
        "client_id": client_id,
        "client_assertion_type": "urn:ietf:params:oauth:client-assertion-type:jwt-bearer",
        "client_assertion": client_assertion,
    },
    timeout=10,
)
```

Here `client_assertion` is a JWT from the app's identity provider, and a successful response holds the new `access_token` and `refresh_token`. This is only the bare call, with nothing to deal with failures. That logic has to be added with care, because some retries after a failed refresh end the customer's connection, and some failures mean pausing the refreshes of every customer.